**Meeting the read-before-overwrite rule from the shell**

Before Claude Code's Write tool replaces an existing file, some models and files demand that Claude has read it in the current conversation. The Read tool isn't the only way to get there. Looking at the file through a shell command can qualify too, subject to the rules the Edit tool follows. Claude runs such commands with the Bash tool.